**Protecting the API key when contributors can edit the review workflow**

A contributor with permission to push a branch is able to change a CI workflow inside their own pull request. Anthropic's pr-review-crew quickstart, a crew of Claude agents that reviews pull requests, raises this risk in its README for its own workflow. The advice is to choose either an environment with required reviewers as the place the key lives, or a key whose spend limit is low. The key in question is the one stored as the secret `ANTHROPIC_API_KEY`.